Delete Workspace Member is an endpoint of the Claude API that removes a user's membership in a workspace. It uses the HTTP `DELETE` method on a path under the organization's workspaces:

```
DELETE /v1/organizations/workspaces/{workspace_id}/members/{user_id}
```

Both placeholders are filled in by the caller: `{workspace_id}` names the workspace, and `{user_id}` names the person whose membership ends. The base address for the request is `https://api.anthropic.com`.